**Q: Is there a `jq -r` equivalent in the `ant` CLI? My shell variable ends up with quote marks around the ID.**

Yes: `--raw-output`, or `-r` for short. This global flag of the Claude API's `ant` CLI prints string results with no surrounding quotes, the same idea as `jq -r`. Combine it with `--transform`, which selects a field by GJSON path, to capture a clean value. This example creates an agent (a beta resource) and stores its ID:

```bash
AGENT_ID=$(ant beta:agents create \
  --name "My Agent" \
  --model '{id: claude-opus-5-6}' \
  --transform id --raw-output)
```

Don't confuse it with `--format raw`, a separate option that prints the raw JSON bytes of the response body.